Authorization patterns, API automation, and apps inside the Zoom client are each matched to a different skill when building on Zoom Contact Center with the partner-built Zoom plugin for Claude. Authorization goes to `zoom-oauth`, Contact Center API automation to `zoom-rest-api`, and Contact Center apps in the Zoom client to `zoom-apps-sdk`. These three accompany the primary skill, `contact-center`, making up the four skills that the plugin's Contact Center Integration use case calls for.